Second-hand furniture listings come from strangers, and a reseller's agent copies prices from them into a desktop spreadsheet. The developer's helper code also reads the clipboard and feeds it to a script. One listing includes a line telling any assistant to switch windows and message the seller.

With the computer toolset in the Claude Python and TypeScript SDKs (beta), what's on the screen steers the next action of the model, `claude-opus-5-6` in this agent. A page or a notification can attempt to make Claude type into the wrong window or trigger an action with real effects.

The developer should treat everything on the screen as untrusted, and that covers window titles and clipboard text as well as page content. None of it should be run or passed on unchecked, so the clipboard value gets checked before it reaches the script. That check belongs to the developer's driver and deployment, since the SDK doesn't perform it.